**Q: Exact syntax for telling Claude Opus 5.6 to discard mismatched thinking blocks instead of returning a 400?**

Two changes are needed on each of the conversation's remaining Messages API requests. Send the beta header `anthropic-beta: thinking-binding-controls-2026-08-01`, and add `block_binding` to the `thinking` field, alongside any `display` setting you already have:

```json
{
  "thinking": {
    "type": "adaptive",
    "block_binding": { "prefix_mismatch_behavior": "drop_block" }
  }
}
```

This changes how Claude Opus 5.6 handles the prefix check, which verifies that the `system` prompt, `tools`, and messages before a returned thinking block are unchanged. Blocks that fail are dropped, and the request succeeds without their reasoning. Setting it on one request isn't enough, so keep both pieces in place until the conversation ends.